**Q: What must each tool's registration include before I ship a Node MCP server?**

The implementation quality checklist in the Node/TypeScript guide of Anthropic's mcp-builder skill (anthropics/skills) asks that every tool be registered with `registerTool` and include `title`, `description`, `inputSchema` and `annotations`. Four annotations must be set correctly: `readOnlyHint`, `destructiveHint`, `idempotentHint` and `openWorldHint`. The guide's user search tool, `example_search_users`, sets them this way:

```typescript
annotations: {
  readOnlyHint: true,
  destructiveHint: false,
  idempotentHint: true,
  openWorldHint: true
}
```

The checklist also calls for a focused implementation, meaning that the most important and valuable tools are implemented. The guide covers v1 of `@modelcontextprotocol/sdk` and is only for projects that already depend on v1.